An `mcpdo` connection runs one call at a time. In this experimental Model Context Protocol (MCP) client, commands sent to the same connection from other shells queue behind the call in flight. Elicitation, where a call waits on a question, is handled differently: while a call is parked on an elicitation, new calls on that connection are refused until it is answered. A long call does not block other connections.